Kwame is a brand strategist about to turn a discovery report and three PDFs into a guidelines document. He has two questions first: what shape the finished document will take, and how confidence gets scored.

He is using the Brand Voice plugin by Tribe AI in Claude Cowork, where the `guideline-generation` skill orchestrates this step. Its `references/` folder has one file for each of his questions:

```
skills/guideline-generation/references/
├── confidence-scoring.md
└── guideline-template.md
```

`confidence-scoring.md` sets out the scoring methodology, and `guideline-template.md` contains the full output template. After reading them, Kwame starts the workflow with the plugin's slash command:

```
/brand-voice:generate-guidelines from the discovery report and these 3 PDFs
```